A 30% cut in time spent on routine tasks is the first result that Anthropic reports in its case study of TRY, the Norwegian advertising and marketing group. The time recovered went to creative and strategic work of higher value to customers, by the case study's account. Claude Enterprise was the product TRY used to reach that number.